**Q: My build script deletes and recreates my project folder at the same path. The folder is clearly there again, so why does Claude Code keep saying "The current directory no longer exists"?**

Your shell still holds the deleted directory, even though a new one now has the same path. Re-enter it before launching Claude Code:

```bash
cd "$PWD"
claude
```

Leaving the directory and coming back works too. In the simpler case, where the directory was deleted or moved and nothing replaced it, change to any directory that exists, such as your home or project directory, and run `claude` again. Until you do one of these, Claude Code can't read its working directory and exits with code 1 before starting a session.